**A "load more" button in yesterday's browser tab**

A coding bootcamp's mentor app shows a transcript one page at a time and keeps the next-page token in the tab. Mentors who come back to an open tab the next afternoon click "load more" and get an error.

The app reads local sessions, which run on users' machines, through the Claude Compliance API endpoint `GET /v1/compliance/apps/sessions/local/{session_id}/messages`. Its `page` cursors expire 24 hours after the walk began, where a walk is one pass through the pages. The clock starts with the walk, not with the latest click, and an expired cursor returns a 400 `invalid_request_error`.

The only remedy is to request the transcript again with no `page` parameter. That new walk follows the retention boundary in effect when it starts, so messages that aged out of the retention period in the meantime are no longer returned.